Kick, the Claude marketplace plugin for the Kick accounting ledger, lists two tools for documents, `documents_query` and `documents_download`. Its tool list continues with four more query tools, which are `entities_query`, `activity_query`, `tasks_query` and `reports_query`. Two context tools come after those in the listing, named `context_browse` and `context_resolve`.